Someone at a weather-station network dropped a sensor export with over a million rows into the folder where the assistant keeps its notes. The developer must decide what to send back for that file, and how ordinary notes should look.

The Claude memory tool's `view` command, run by the application's handler, has a recommended format for files:

```text
Here's the content of /memories/notes.txt with line numbers:
     1	Hello World
     2	This is line two
```

The header names the path, and every following line is `{line_numbers}{tab}{content}`. Counting begins at 1. Each number is right-aligned in 6 characters with space padding, and a tab separates it from the text.

The sensor export gets an error instead. Files with more than 999,999 lines should return "File {path} exceeds maximum line limit of 999,999 lines." These strings are recommendations, and other wording is allowed.